# How to run Claude Code sessions, following three YC founders' advice

Claude Code is Anthropic's agentic coding tool. These steps collect the practices that Jack Stettner (CTO of Ambral), Tanner Jones (CEO of Vulcan Technologies) and Christopher Minge (CTO of Vulcan) shared in an Anthropic article dated November 17, 2025.

1. **Give each phase its own session.** Keep research, planning and implementation apart. "Don't make Claude do research while it's trying to plan, while it's trying to implement," Stettner advised. "Use discrete prompts and make those into discrete steps." Open a new Claude Code session for each major phase.

2. **Carry forward conclusions only.** Pass the distilled results of one phase to the next and leave the full context history behind. The article says this separation prevents context contamination and lets each phase focus on its core objective.

3. **Check your prompts for contradictions.** Stettner traced unexpected or low-quality output, in his experience, generally to a contradiction in a prompt. Choose deliberately what information enters the system prompt and when a new conversation begins, "because you don't want to cloud your context."

4. **Watch while it works.** Jones suggested scrutinizing the chain of thought, meaning the reasoning shown as Claude Code works. "Have your finger on the trigger to escape and interrupt any bad behavior," he said. The article adds that catching a wrong direction within the first few tool calls saves significantly more time than letting a misguided approach run to its end, and that this matters especially with multiple instances.

5. **Act as delegator and checker.** Minge likened the experience to handing ideas and tasks to a co-worker who makes mistakes frequently. He described his own role as delegating to several Claude Code instances, getting good at checking for common mistakes and communicating ideas effectively.